**Q: How bad is it if our self-hosted Claude Managed Agents signing key leaks? I assumed swapping it on our servers would end the problem.**

It's serious, and swapping it locally doesn't end it. Workload authorization grants (beta) are short-lived JWTs that your server signs to identify an agent, then trades at an authorization server for an OAuth access token. Whoever has the signing key can sign as any agent. A leaked key goes on working until every authorization server has dropped it, so one that still accepts the old key leaves the exposure open. After a leak, get each authorization server's owner to drop the key.